A third of the replies in each session, 15 of 45, crossed 100,000 prompt tokens on Claude Haiku 5.5 when Anthropic left the Messages API to summarize at its default point of 150,000 tokens, and so did all 3 summaries. That crossing matters because the model bills such prompts at long context prices. In the same October 21, 2026 test, with 10,000-token user turns, prompts peaked at 97,269 tokens once the trigger for compaction at a token threshold was set to 90,000.